An AWS administrator at a media company keeps a spreadsheet of who set up which agent, and nobody remembers to fill it in. When she tidies up, she has no idea whom to ask about an unfamiliar one.

Claude Managed Agents on Amazon Bedrock (beta) records this in the agent object's `created_by` field. It identifies the caller that created the agent and is the same on every version, so it names the creator rather than the latest editor. Its `type` decides which fields are present:

- `person_actor`, a person who signed in through an identity provider, has `issuer` and `subject`.
- `role_actor`, an IAM role, has `arn` and `role_id`.
- `iam_user_actor`, an IAM user, has `arn` and `iam_user_id`.
- `root_user_actor`, an AWS account's root user, has `arn`.

She replaces the spreadsheet with a report that branches on `type`. It also handles a null `created_by`, which means that no creator was recorded.